This `export` line sets `COMPOSE_FILE` for a self-hosted Claude Managed Agents stack that runs on Docker Compose with one extra file:

```bash
export COMPOSE_FILE=docker-compose.yml:docker-compose.egress.yml
```

It names the base file, `docker-compose.yml`, alongside the additional `docker-compose.egress.yml`, with a colon between them. The list must be complete, so a stack that has a `docker-compose.override.yml` needs that file in it as well. Set the variable in the terminal where you run Compose commands for a rollback or for restoring the idle cleanup limit.